A school board member is reading a proposal to bring an AI tool into the district's classrooms and wants to know what the vendor actually is and which AI model sits underneath it. The tool is MagicSchool, an AI copilot for K-12 educators and students. A copilot in this sense is an assistant that works alongside a person.

Anthropic's customer case study on MagicSchool answers the board member's questions. MagicSchool uses Claude, and the product listed for it is the Claude Platform. It applies Claude to three jobs: streamlining lesson planning, providing personalized feedback to students, and creating engaging content for students. The case study classifies MagicSchool as a small company in the education industry, located in North America.